**Q: I edited the agent files in the Sentry triage Managed Agents quickstart. My understanding is that running `./agents/setup.sh` again is enough to get the scheduled deployment onto my changes. True?**

True. In the Sentry triage quickstart from anthropics/claude-quickstarts, a deployment pins an agent version. Re-running `./agents/setup.sh` publishes your file edits as a new agent version and re-pins the deployment through `deploy.py`. One warning applies to `ant apply`, the command the script uses to provision the agent, environment and vault. If it prints `refusing to apply`, the quickstart's `CLAUDE.md` tells Claude to show the user the reason before reaching for `--force`.